# Code review: switching a self-hosted Claude Managed Agents server to Microsoft Foundry

**Change description:** Move our Docker Compose install from the Claude API to Foundry. Agents use `claude-opus-5-6`, deployed as `team-a-opus` on `my-resource.services.ai.azure.com`. The Foundry key is added to `.env`. Rollout: restart the servers.

```yaml
inference:
  provider: foundry
  foundry:
    resource: my-resource.services.ai.azure.com
```

**Comment 1: `resource`.** This setting takes the Foundry resource name, which is only the first part of the hostname. Use `my-resource`.

**Comment 2: deployment name.** Each Foundry request names a deployment, and the server sends the model ID as that name. Ours is called `team-a-opus`, so it needs a mapping:

```yaml
inference:
  provider: foundry
  foundry:
    resource: my-resource
  model_id_overrides:
    claude-opus-5-6: team-a-opus
```

**Comment 3: which variable holds the key.** The change puts the Foundry key in `ANTHROPIC_API_KEY`. Under `foundry`, the server ignores that variable, along with `ANTHROPIC_AUTH_TOKEN` and `ANTHROPIC_BASE_URL`. That holds for every provider other than `anthropic`, except for a model gateway whose key the server is told to read from one of them. No Claude API key is needed here. Set `ANTHROPIC_FOUNDRY_API_KEY` and pass it to the server in the Compose stack. On Kubernetes it would go in the `cma-server-upstream` Secret, which is named differently under `earlierNames: true`.

**Comment 4: rollout.** The sequence for a provider change is settings, credential, restart, then check the provider. Since this change edits `.env`, replace the restart with `docker compose up -d`. A restart rereads neither `.env` nor `docker-compose.yml`.